**How does the Claude Cookbook RAG guide check whether the final answers are any good, and not just the retrieval?**

It runs a separate end-to-end evaluation over 100 questions. In the guide "Retrieval augmented generation" (published July 2, 2024), the RAG system, which retrieves documents and hands them to Claude to answer from, produces a Generated Answer for each question. A second model acts as judge and compares that answer with a reference, the Correct Answer, then rules it correct or incorrect.

The recorded run used Claude 3 Haiku for generation and Claude 3.5 Sonnet as the judge, so expect different absolute values on current models. A full run can take a while and may hit rate limits, depending on your usage tier.